While debugging a deployment in a DevOps chat tool, an engineer pastes a live database password into the fourth message of a twelve-message thread. The tool, built on Claude Sonnet 5.5, has a button that scrubs the password from the saved history, and the developer wonders whether that is enough.

It is not. Claude Sonnet 5.5 uses preserved thinking, which ties each thinking block (reasoning from an earlier turn that the code sends back) to everything before it. When secrets, personal data, or injected text are removed from a Claude conversation history, every thinking block after the first place that content appears must be removed too. Here that means all thinking blocks after message four.

The trade-off is that Claude then works without that reasoning. Leaving the later blocks in after the edit makes them fail the prefix check, and the request can get a 400 error.